Settings for a community radio station's song-intro writer live in one file, and the Java service loads every entry as generic JSON before applying it to the request. Calls to Claude now fail with an `AnthropicInvalidDataException`.

The Anthropic Java SDK lets a `JsonValue` (a raw JSON value from `com.anthropic.core`) stand in for many documented body parameters, but three are excluded on a Messages request: `model`, `maxTokens`, and a non-null `thinking` value. The SDK reads those before sending the request, so a `JsonValue` override there makes both `create()` and `createStreaming()` throw that exception. The fix is to stop wrapping those entries and set them in their regular form:

```java
import com.anthropic.models.messages.MessageCreateParams;
import com.anthropic.models.messages.Model;

MessageCreateParams params = MessageCreateParams.builder()
    .model(Model.CLAUDE_OPUS_5_6)
    .maxTokens(1024L)
    .addUserMessage("Introduce the next jazz track")
    .build();
```

When the file names a model that has no constant, the `of()` method on `Model` covers it.